**We route computer use across old and new Claude models. Do they share one screenshot limit?**

No, there are two tiers on the Claude API.

| Models | Long edge | Total |
| --- | --- | --- |
| Claude Opus 4.7 and later | 2,576 pixels | 4,784 visual tokens (about 3.75 megapixels) |
| Earlier models | 1,568 pixels | about 1.15 megapixels |

Every model that supports `computer_toolset_20260801` is in the higher tier, so traffic that uses the toolset can be sized to the first row. A screenshot has to satisfy both columns for its model: the long edge and the total. Have your router pick the resize target according to the model that will receive the image. With the toolset, the API rejects an oversized `tool_result` image with a validation error instead of shrinking it.